`client.beta().agents()` and `client.beta().sessions().events()` are two separate entry points for Claude Managed Agents in the Java SDK's beta namespace. The first covers the lifecycle of an agent, the persistent definition: `update`, `versions().list` and `archive` are found there, and each takes the agent ID. The second is where messages are sent, and its `send` method takes the session ID. Below, `updateParams` is an `AgentUpdateParams` and `sendParams` is an `EventSendParams`.

```java
client.beta().agents().update(agent.id(), updateParams);
client.beta().agents().versions().list(agent.id());
client.beta().agents().archive(agent.id());

client.beta().sessions().events().send(session.id(), sendParams);
```